A finance team opened a Slack channel for month-end close, and Claude says there that it can't reach the accounting service it uses in other channels. Tomás, their administrator, wants it working before Friday.

Claude Tag applies each connector, its link to an outside service, per place, so Tomás needs to apply the accounting connector to the new channel:

1. At `claude.ai/admin-settings/claude-tag`, under **Claude's access**, open the **Claude's connectors** tab and open the connector's page.
2. Under **Assign access**, either pick the credential in the **Access** column of the channel's workspace, or select **Add place** to add the channel.
3. Select **Save changes**.

If a bundle (a group of access items) holds the connector, the steps differ: Tomás adds the channel to that bundle's **Where it applies** list instead. Either way, he tests in a new thread.